**Q: I've got an app on an earlier Claude model and I'm nervous about moving it to Opus 5.6. Can Claude help, ideally by showing me the damage before touching anything?**

Yes, through the `/claude-api` command. To see what would break on Claude Opus 5.6 with no edits:

```text
/claude-api list what breaks moving to claude-opus-5-6. Don’t edit code.
```

Once you're ready, migrate the project:

```text
/claude-api migrate this project to claude-opus-5-6
```

The command can also revise your prompts for the model, limited to behavior you confirm:

```text
/claude-api update this project’s prompts for claude-opus-5-6. Only fix behavior that I confirm.
```

If you'd prefer to start fresh, ask for a small new app:

```text
/claude-api build a small app that uses claude-opus-5-6
```